**The Productivity plugin and its place in a voice-profile workflow**

The Productivity plugin for Claude is built around a person's working day. It manages tasks, helps plan the day, and accumulates memory of important context about the person's work. To stay organized and on track, it syncs with three kinds of tools: calendar, email and chat.

Two of the plugin's slash commands concern memory. The first, /memory-management, is a two-tier memory system. With it, Claude can save what it learns about how someone works. The second, /update, syncs tasks and refreshes memory from the person's current activity.

These pieces matter for "Write in my voice," a workflow in Claude Cowork in which a person builds a profile of their own writing style. The profile is stored as a custom skill called /my-voice. That skill does not ship with the plugin. The plugin supplies /memory-management, and the person builds /my-voice on top of it.

Although the two fit together, the plugin is not a requirement for the workflow. In some organizations an admin manages plugins, and Productivity may not be available yet. A person in that position can skip the plugin step entirely and still begin, since the prompt that starts the workflow ("Read my sent messages and tell me about my tone and writing style.") runs without it.